The Programs page in the Claude Console, at https://platform.claude.com/settings/programs, tells a company whether it is already eligible for Enterprise Frontier Safeguards (EFS), which is in beta. If the page shows **Enterprise Frontier Safeguards**, the company goes directly to step 5 of the application process, Finish setup. This check applies on Claude Platform, Claude Platform on AWS, and Claude Models on Google Cloud (Anthropic managed).